**Q: A colleague told me the Microsoft Learn MCP Server only works with GitHub Copilot. I'd been hoping to use it with a different agent, so is that true?**

No, that is mistaken. The Microsoft Learn listing in the Claude marketplace names GitHub Copilot as one example of a client, not as the only one. According to that listing, the server "enables clients like GitHub Copilot and other AI agents to bring trusted and up-to-date information directly from Microsoft's official documentation." Other AI agents are explicitly included, and the same listing offers an "Add to Claude" button. The description of the information as trusted and up to date is the listing's own claim, and the origin it gives for that information is Microsoft's official documentation.